**When Claude spots a problem outside your current work**

While Claude Code helps with one job in the Claude Desktop app, it may come across a different issue that deserves a fix. It raises the issue in the chat as a proposal, and the placement is up to you. The work can move to its own session, meaning a separate Code tab conversation with its own history, or stay in the conversation where it came up. The Code tab treats this kind of proposal as a suggested task.